A download link that serves a ZIP archive gives Claude's web fetch tool something other than text, HTML or PDF. For such content, the Claude API estimates whether it fits in what is left of the context window, and a negative estimate can turn the result into an error. The check doesn't apply to fetches from dynamic filtering, the code-based filtering in `web_fetch_20260209` and later for Claude 4.6 and later models and Claude Mythos Preview. The error code is `content_too_large`.